Two addresses refer to the same sample server in the quickstart for MCP tunnels, a Claude Platform research preview. Claude uses `https://echo.<your-tunnel-domain>/mcp`. The proxy uses `http://hello-mcp:9000`, built from the server's Docker Compose service name and port. A single line in `config/mcp-proxy.yaml` pairs the name `echo` with that Compose address, and it sits under the `routes` key:

```yaml
routes:
  echo: http://hello-mcp:9000
```